Two parts make up `narrative.md` in the `/claude-api hillclimb` loop, which improves a Claude-powered app round by round against a fixed eval. The current status table, with one row per round, comes first. Under it sits a single short paragraph, authored by the model, naming the variant that is winning and explaining why. Both parts are brought up to date after every scored round by rewriting the whole file. The file is a snapshot of the story so far and is never extended as an append-only log.